# Worked example: two turns of a message thread over HTTP

This example uses message threads, a beta feature of the Claude Messages API that lets a follow-up request send only new messages. Both requests go to `POST /v1/messages`, and both carry the beta header, which is required on every request of the thread:

```
anthropic-beta: message-threads-2026-08-12
```

The first request creates the thread. It looks like any stateless request, with full `messages`, `system` and, if the application has them, `tools`. The only addition is the `thread` field.

```json
{
  "model": "<model id>",
  "max_tokens": 1024,
  "system": "You help plan vegetable gardens.",
  "messages": [{"role": "user", "content": "What grows well in partial shade?"}],
  "thread": {"type": "create"}
}
```

The response is a normal message. Its `id` now identifies the stored conversation, which includes the reply Claude just wrote. The second request points at that `id`:

```json
{
  "model": "<model id>",
  "max_tokens": 1024,
  "messages": [{"role": "user", "content": "Which of those can I sow in March?"}],
  "thread": {"type": "continue", "previous_message_id": "<previous response id>"}
}
```

Two things are absent from the second body. The earlier question and answer are gone, since a continue request holds only the messages since the previous response. The `system` field is gone too. On a continue request `system` and `tools` must be left out entirely, and the API answers with a 400 if either appears, even with the value `null`.

Nothing in this exchange was cached by the thread itself. Prompt cache breakpoints are still the developer's choice (with some limits that differ for threads), and the smaller second body doesn't alter pricing or rate limits.